**Q: What does Claude actually do inside the Nevis product? I'm an advisor and want to know which chores it covers.**

Claude powers several core workflows in Nevis, an AI platform for wealth management. AI Meeting Agents create transcripts, correct speech-to-text errors, and generate client meeting summaries and notes. Smart Tasks automatically creates complete task items, each with a title, subtasks, a description and assignees. Smart Emails drafts context-aware messages that draw on meeting history and adapt to each advisor's writing style. A financial advisor at United Capital described the result after a meeting this way: "all my notes are there, my to-do list is up to date and there's a recap email ready for me to review and send to my client."